**Fixing "Claude Code on Windows requires either Git for Windows (for bash) or PowerShell"**

The error has two fixes, and either one is enough:

- **PowerShell 7**: install it from https://aka.ms/powershell. It provides `pwsh`.
- **Git for Windows**: download it from https://git-scm.com/downloads/win, select "Add to PATH" during setup, and restart your terminal once the installation finishes.

Choosing Git for Windows also enables Claude Code's Bash tool, which is useful when you work with Bash-based scripts and tooling.